Headless 360, the Salesforce server used by the `crm-autopilot` skill in Anthropic's small-business plugin, exposes four tools: `discover`, `describe`, `dispatch_readonly` and `dispatch`. Each Salesforce step in the skill uses them in the same three-beat flow. First, `discover` takes a need stated in plain words, such as "find a contact by email", and returns ranked operations. Second, `describe` shows the chosen operation's parameters and any ordered steps. The skill says never to skip this, because parameter names belong to the operation and not to the skill's reference file. Third, `dispatch_readonly` or `dispatch` makes the call.